The core session endpoints of the Zoom Events API are five operations, each tied to a granular OAuth scope in the reference file of the partner-built Zoom plugin (Anthropic's knowledge-work-plugins GitHub repository). Each scope shown here has a second form ending in `:admin`.

| Operation | Scope |
|---|---|
| List sessions | `zoom_events:read:list_sessions` |
| Get the session information | `zoom_events:read:session` |
| Create a session | `zoom_events:write:session` |
| Update a session | `zoom_events:update:session` |
| Delete a session | `zoom_events:delete:session` |